Deepak has a spreadsheet of benchmark runs for his Claude API agent and catches himself moving the goalposts whenever a favorite configuration loses. The Claude latency optimization cookbook (November 2, 2026) avoids this in Python by fixing each product's bounds before any result is viewed:

```python
@dataclass(frozen=True)
class Bounds:
    bar: float   # share of tasks needed right, 0.95
    metric: str  # "p50", "p90", "first token p50", or "first token p90"

    def outside(self, cfg):
        return "under the bar" if RACE.value(cfg, "correct") < self.bar else ""

inside = [cfg for cfg in SETTINGS if not bounds.outside(cfg)]
inside.sort(key=lambda cfg: RACE.value(cfg, bounds.metric))
pick = inside[0]
for cfg in inside:
    tied = cfg != pick and RACE.versus(cfg, pick, bounds.metric).verdict == "not significant"
```

`RACE` holds the notebook's test results, `SETTINGS` lists the tested configurations, and `bounds` is one product's `Bounds`. Settings under the bar are dropped, the rest are sorted by the metric, and the first becomes the pick. A setting whose difference from the pick is "not significant" is marked as tied with the fastest.